# Skipping the script for unrelated commands

Starting a process for each Bash call is wasteful when a Claude Code hook script cares only about deletions. A group with `"matcher": "Bash"` activates for `npm test` just as it does for `rm`, and by default all handlers in an activated group run. To keep the script from spawning unless a Bash subcommand fits the pattern `rm *`, add a second, finer condition to the handler itself:

```json
{
  "type": "command",
  "if": "Bash(rm *)",
  "command": "${CLAUDE_PROJECT_DIR}/.claude/hooks/block-rm.sh",
  "args": []
}
```

That finer condition is the optional `if` field.